**Pressed Shift+Tab in Claude Code, got acceptEdits. Where's plan mode?**

Someone told me Shift+Tab is the plan mode shortcut, but one press put me somewhere else.

**Answer:** You're one press short. Shift+Tab cycles through modes in Claude Code, and plan mode takes two presses:

1. The first press of Shift+Tab enters acceptEdits mode, which is what you saw.
2. The second press brings you to plan mode.

Since you're already in acceptEdits, hit Shift+Tab once more. Plan mode is where you ask Claude to lay out its approach before anything is changed, for instance with "Plan how you'd add rate limiting to the public API. Don't change anything yet."